**Retiring a home-made response cleaner**

A price-comparison agent has Claude read product pages and process them in code, and only the final table gets stored. The developer wrote a function that walks each response and deletes the raw page blocks before saving.

The Claude API can leave those blocks out itself. In `web_fetch_20260318` or later, the web fetch tool takes `"response_inclusion": "excluded"`:

```json
{
  "tools": [
    {
      "type": "web_fetch_20260318",
      "name": "web_fetch",
      "response_inclusion": "excluded"
    }
  ]
}
```

When a completed code execution call in the same response consumed a fetch, both halves of the nested pair disappear: the `server_tool_use` block that made the call and the result block that held the page. The option exists for agentic workflows with no use for raw page content. Results of direct calls, and of code execution calls that paused before completing, still arrive in full.